**Q: Hospitals digitized their records years ago, so what does UTMB's AI chief think is still broken?**

Dr. Peter McCaffrey, Chief Digital and AI Officer at the University of Texas Medical Branch (UTMB), describes the problem as one of search, retrieval and comprehension. In Anthropic's case study on Qualified Health and the University of Texas System, he called it "90% of what we do" and said it is where so much of the workforce gets burned out and where most care gaps accumulate. He added that the data and the responsibility to patients keep growing while the workforce is not keeping pace. McCaffrey also said, "People both want and deserve a level of access to healthcare that our workforce can't realistically deliver without AI augmentation."